A small-town journalist wants to look into land near a local road but has never used mapping software. He can describe what he wants to know in a sentence, yet he has no idea how to turn that sentence into a map.

With MAIA, a geospatial research engine for questions about places in the United States, he can ask in that sentence. A user asks the question in plain language, and MAIA's agent researches it and builds the answer as a project. The project has two parts: a map and a table. So he types his question as he would say it aloud, and the agent does the research. Each answer links to the full map and table in MAIA, so he can follow that link to see the complete results. MAIA is available as a connector in the Claude marketplace.